Anthropic's Enterprise AI Transformation Guide for Life Sciences argues that "Technology alone cannot drive adoption in science." People and scientific workflows, it says, have to evolve alongside the technology. The guide warns that organizations treating change management as an afterthought struggle with AI adoption, and that the struggle is especially likely when scientists see AI as adding work rather than removing it.